**Reference card: beta headers for mid-conversation updates on the Claude API**

Models with preserved thinking check that the content before a thinking block is unchanged (the prefix check), and a request that fails can get a 400 error. Each update below avoids editing what was already sent, and each is a beta feature with its own header. Platform support differs by header.

| Update | What you send | Beta header |
|---|---|---|
| Offer or withdraw a tool known from the start | Declare every tool on the first request, with `defer_loading: true` on those offered later. Name the tool in a `tool_addition` or `tool_removal` block of a system message. | `inline-tools-2026-09-15` or `mid-conversation-tool-changes-2026-07-01` |
| Add a tool you learned of later, or one with a changed schema | Define the tool in a `tool_addition` block of a system message. | `inline-tools-2026-09-15` |
| Add a late tool where the platform lacks `inline-tools-2026-09-15` | Append it to the end of `tools` with `defer_loading: true`, which isn't a change, then offer it by name. | `mid-conversation-tool-changes-2026-07-01` |
| Connect an MCP server late through the MCP connector | Define its `mcp_toolset` in a `tool_addition` block. | `inline-tools-2026-09-15`, plus `mcp-client-2026-09-15` or `mcp-client-2026-11-21` |
| Remind Claude for one turn | Put a system message with `clear_at: "next_user_message"` after the user message carrying the `tool_result` blocks. | `mid-conversation-system-clear-at-2026-08-21` |
| Clear old tool results and the images in them | Use context editing: `context_management` with an edit of type `clear_tool_uses_20250919`. | `context-management-2025-06-27` |

Two rows need extra care. The MCP row is the only one that takes two headers together. For the reminder row, Claude Sonnet 5.5 shouldn't receive such a message after every tool result.